Narrowing a Claude Platform usage or cost report to a few chosen projects starts with their IDs, which appear in report rows as `claude_project_id`. Each ID goes into the URL as an entry of the form `claude_project_ids[]=claude_proj_...`, and for an upgraded project every one of its IDs gets a separate entry. When the goal is instead a breakdown with a row per project, the Usage and Cost Analytics API parameter to send is `group_by[]=claude_project_id`. Project reporting is in beta under `analytics-usage-cost-2026-08-24`.